**Annotated terminal session: from application to enrollment as an EFS platform on Amazon Bedrock**

These commands make an AWS account a platform for Enterprise Frontier Safeguards (EFS), meaning that its owner can offer EFS to customers it serves with Claude through Bedrock. Between commands, some work happens in a browser and some at Anthropic.

```bash
aws iam enable-outbound-web-identity-federation
```

Outbound identity federation comes first. With it on, AWS can confirm to Anthropic who owns the account.

```bash
aws bedrock start-trusted-access-program-account-application \
  --program-identifier anthropic-efs-platform \
  --region us-east-1
```

The response carries an `applicationToken`. The session now moves to a browser, at `https://portal.anthropic.com/partner-login/aws#applicationToken=<application token>`. That link is a secret and must be opened within an hour.

It leads to the Verification Portal. The applicant signs in to the Anthropic organization that will hold the user profiles (which identify end customers to Anthropic), links the AWS account, applies to be a platform, and accepts the EFS terms for customer use. The applicant can't reverse the account link alone.

```bash
aws bedrock get-trusted-access-program \
  --program-identifier anthropic-efs-platform \
  --region us-east-1
```

Anthropic reviews the application, and the status `eligible` signals approval. Enrollment is still a separate step. Before it, the platform runs `put-trusted-access-program-account-enrollment` with `--opt-in disabled` for `anthropic-efs` and for `anthropic-edc`, turning off EFS and Enterprise Data Controls for the account. That could end the account's zero data retention too, which is why an account with zero data retention, or with EFS for the company's own traffic, shouldn't be used.

```bash
aws bedrock put-trusted-access-program-account-enrollment \
  --program-identifier anthropic-efs-platform \
  --opt-in enabled \
  --region us-east-1
```

This last command enrolls the account in the platform program.